Anthropic-managed git normally has a session's child Claude Code process open a WebSocket connection to `api.anthropic.com` for github.com traffic from `git` and `gh`. Behind a self-hosted Agent Proxy, the proxy relays GitHub traffic to Anthropic in place of that connection, and Anthropic receives what is relayed. The Agent Proxy runs in your network, is in public beta and needs Claude Tag. This applies to Claude Code self-hosted environments, which are off by default and in public beta on Team and Enterprise plans.